**Comparison: authoring and reviewing with Lightbringer in Claude**

Lightbringer appears in the Claude marketplace as a plugin for managing patents and inventions. After a user connects their Lightbringer organisation, the chat becomes the place to search the portfolio, to draft, validate and submit inventions, and to collaborate on patent reviews. Two of those activities, authoring and reviewing, deal with different objects and offer different actions.

| | Authoring | Reviewing |
|---|---|---|
| Object | An invention disclosure, the written account of an invention | A patent review |
| Starting point | The Lightbringer authoring template | The list of reviews |
| Actions | Draft, validate against the schema, update, submit for review | Read the document and comment threads, respond, add comments, reply to comments |

An author produces new material: the disclosure is drafted against the template, validated against the schema, and then updated or submitted for review. A reviewer works on a document that exists, and comments are anchored to specific passages of it.

Five tools belong to the reviewing side: `list_reviews`, `get_review`, `respond_to_review`, `add_comment`, and `reply_to_comment`. Four more sit outside both the review and invention groups: `search`, `fetch`, `check_task_status`, and `whoami`. Counting the invention tools as well, the plugin lists 17 in all.